`OfDisabled` is the Anthropic Go SDK union variant that disables thinking, Claude's internal reasoning. On Claude Opus 5 its acceptance depends on the effort level, set with `Effort` under `OutputConfig`. The Claude API allows it at effort `high` or lower and returns a 400 when it is paired with `xhigh` or `max`.

```go
// Claude Opus 5: valid only at effort high or lower
Thinking: anthropic.ThinkingConfigParamUnion{OfDisabled: &anthropic.ThinkingConfigDisabledParam{}},
```